**Help me do the math: one Claude API request reads 10,000 tokens from the prompt cache, writes 2,000 with a 1-hour TTL, and has 500 normal input tokens. How much Priority Tier input capacity does that burn?**

It burns 5,500 tokens. For organizations with an existing Priority Tier commitment (no longer sold; service tiers are legacy), input counts at these rates:

| Input type | Capacity per token |
| --- | --- |
| Cache read | 0.1 |
| Cache write, 5-minute TTL | 1.25 |
| Cache write, 1-hour TTL | 2.00 |
| Ordinary input | 1 |

So 1,000 + 4,000 + 500 = 5,500. With a 5-minute TTL the write would count as 2,500. These burndown rates reflect relative token pricing, but cache read prices differ by model, so don't treat 0.1 as a billing figure. US-only inference (`inference_geo: "us"`) on Claude 4.6 and later models counts input at 1.1.